While moving an onboarding script to Google Cloud, a platform engineer at an accounting-software firm updates the URL and stops at the line that reads `Authorization: Bearer $ANTHROPIC_API_KEY`. He needs to know what belongs there now.

The script calls Create User Profile, which registers an end customer and returns the ID to send on requests made for them. On Google Cloud (Anthropic managed), the curl request authenticates with a Google access token instead of an Anthropic API key. The header name stays `Authorization`, and the `gcloud` command supplies the token:

```bash
curl https://claude.googleapis.com/v1/projects/$ANTHROPIC_GOOGLE_CLOUD_PROJECT/locations/global/claudeOrganization/invoke/v1/user_profiles \
    -H 'Content-Type: application/json' \
    -H 'anthropic-version: 2026-10-21' \
    -H "Authorization: Bearer $(gcloud auth application-default print-access-token)" \
    -d '{"metadata": {}, "name": "Example User"}'
```

The shell runs `gcloud auth application-default print-access-token` and places its output after `Bearer`. The other two headers match the call to api.anthropic.com.